**Q: I administer Claude Code on Google Cloud's Agent Platform and have an `availableModels` list. How do I keep the startup checks and their fallback to models on that list?**

Set `enforceAvailableModels` in managed settings, which requires Claude Code v2.1.287 or later. At startup on Agent Platform (formerly Vertex AI), Claude Code checks that your project can use the models it plans to run and may fall back to another model. With this setting, those checks and their fallback are limited to models your list permits.

Each entry is compared with the model ID the checks would send to Agent Platform, so write the list in those IDs. This example permits Opus 4.8 and Sonnet 4.6:

```json
{
  "availableModels": ["claude-opus-4-8", "claude-sonnet-4-6"],
  "enforceAvailableModels": true
}
```